**A two-part display for streamed Claude responses**

A chat window can be split so that a condensed account of Claude's reasoning appears as the stream delivers it, with the reply following. Developers using the Claude API will find this layout in Anthropic's example "Streaming thinking summaries". The interface should tolerate gaps: Claude Opus 5.6 and Claude Sonnet 5.6 deliver each summary only once the reasoning is over, and they can return an empty thinking block even with `display` set to `"summarized"`.